**We call Claude with InvokeModel and Converse on AWS. A Claude feature I want isn't in the Bedrock lists of supported or unsupported features that I've seen, so is it safe to assume it works?**

Don't assume either way, because you can check. Find the feature in Claude Platform's Features overview, open its page, and read the Availability section. The entry that applies to you is labeled "Amazon Bedrock (`bedrock-runtime`)", which is the endpoint behind the `InvokeModel` and `Converse` APIs. Match that label exactly. Bedrock also has a separate `bedrock-mantle` endpoint, which uses the Messages API at `/anthropic/v1/messages` with SSE streaming. For some features, such as the browser use tool, the `bedrock-runtime` entry also lists which models qualify.